Daniel closed his laptop lid at 18:00 during an SSH remote session in Claude Desktop. The Linux host has a 60-minute cutoff for disconnected work, so he expected Claude Code to stop at 19:00 sharp. It was still running several minutes later, and he suspects a broken setting.

The setting is probably fine. The count toward the unattended time limit starts when the host notices that no Claude Desktop is connected to the remote server, not at the moment the lid closes. After a closed lid or a lost network, noticing takes about 5 to 16 minutes with the SSH server's default settings. Daniel should therefore expect the stop roughly 65 to 76 minutes after he closed the laptop.

The limit is the `unattendedLimitMinutes` value in `/etc/claude-desktop-ssh/settings.json`. It is available on Linux hosts and requires Claude Desktop 6.6395.0 or later on each connecting device.